**Q: I want to move a large set of Claude requests into a batch job, but they use remote MCP servers. I thought that only worked on live requests. And if it works, what do the tool calls cost?**

It works in batches too. Requests sent through the Message Batches API can include `mcp_servers`, the parameter of Claude's MCP connector. The connector is a beta feature that reaches remote Model Context Protocol servers without a separate MCP client.

As for cost, MCP tool calls made through the Batches API are priced the same as MCP tool calls in regular Messages API requests.

One condition applies: if an admin has turned off **Allow access to the MCP connector** for your organization, each batched request containing `mcp_servers` gets an `errored` result.